**`meeting_trusted_guest_added` and `meeting_trusted_guest_removed`**

`meeting_trusted_guest_added` and `meeting_trusted_guest_removed` are activity types in the Claude API's compliance feed, `GET /v1/compliance/activities`. The first records that a member added an external guest to their list of trusted guests for meetings. The second records that a member removed an external guest from that list. Each has a `trusted_guest_id` string, the guest's tagged ID (for example "mttg_01HX..."), which stays the same for every record of the same guest in the organization.

```json
{
  "type": "meeting_trusted_guest_added",
  "trusted_guest_id": "mttg_01HX..."
}
```